**Q: What does `/performance-review` in Claude Cowork actually do?**

It is a skill that ships with the Human Resources plugin for Claude Cowork, and it structures a performance review with three parts: self-assessment, a manager template, and calibration prep. The skill comes already set up to gather a report's work for the review period and then draft the review against your own framework, so a manager doesn't have to design that process from scratch. Treat it as a starting point, since you can customize it with your own practices and feedback. If your admin manages plugins and Human Resources isn't available yet, you can skip the skill and draft reviews in Cowork with an ordinary prompt.